# Incident review: a slow report job and a misread timestamp

**Setting.** Suppose a service uses programmatic tool calling on the Claude API with `claude-opus-5-6` and `code_execution_20260120`. The feature lets Claude's Python code call client tools from a code execution container, pausing until the client returns each result. One tool runs a report that can take six minutes.

**Symptom.** On slow reports, Claude's code raises a `TimeoutError`, although the service replies before the `expires_at` value in the paused response's `container` field.

**Cause.** The service treated `expires_at` as its deadline. A pending programmatic call times out after about 4 minutes, and that period begins when Claude's code makes the call, which is before the paused response reaches the client. The `expires_at` timestamp falls after the timeout, so meeting it is not enough.

**A second error.** The team also discarded stored container IDs once `expires_at` passed, assuming the state was gone. That timestamp is a shorter rolling value and does not report the real limit: containers expire 30 days after creation. After about 5 minutes of inactivity a container is checkpointed, and a request carrying its ID within the 30-day window restores it.

**Changes.**

1. Budget tool work to finish well inside about 4 minutes, allowing for time already spent before the response arrived.
2. Store the `id` from the `container` field together with the creation date. These are ordinary code execution containers, and a request that reuses none gets a new one.
3. Send the ID back to keep state between requests.
4. Always include it when answering a pending programmatic call, because the API rejects that request without it.